**I've built a few LLM apps, and I assumed a commerce assistant needs a separate agent each for search, support, planning and so on. Is that how Claude for commerce is designed?**

It isn't split up that way. Claude for commerce, the open-source blueprint for shopping and merchant agents on Claude, uses a single-agent-with-skills design. The shopping agent is one agent with five skills, and the merchant agent has five of its own.

The other elements of the design are UI components exposed as tools, safety enforced by the harness (the code that runs the agent), prompt caching, memory, and evals. For the reasoning behind these choices, read the engineering post "A guide to the anatomy of effective commerce agents" at https://claude.com/blog/the-anatomy-of-effective-commerce-agents.